# Five mistaken beliefs about Claude's thinking titles

Thinking titles are a beta option of the Claude Messages API. A streamed request with `thinking.display` set to `"titles"` and the `thinking-display-titles-2026-12-01` beta receives short lines stating what Claude is working on.

**"Titles are a cheaper way to think."** They change what is displayed and leave the charge as it is. The full thinking tokens are billed.

**"I can show a title as a heading with the summary underneath."** One request can't supply that layout. In each thinking block the titles stand in for the summary, so the choice is one or the other.

**"No new title for a while means the request has hung."** Titles may end while the reasoning is still going, so silence is no evidence of a stall. An interface that needs continued signs of activity can add an estimated token count to the same stream.

**"My Managed Agents agent can use the same setting."** An agent has no `thinking` field, which leaves nowhere to put a display value. Titles exist only on the Messages API. Session events are the way to follow an agent's progress in Managed Agents.

**"Sending the header is harmless as long as I pick another display value."** That fails for a HIPAA-enabled organization. Titles aren't eligible for HIPAA readiness, and every request from such an organization that includes the `thinking-display-titles-2026-12-01` header gets a 400 error. Two changes are needed in that case: remove the header, and use a display value other than `"titles"`.